# What the Cash Flow Snapshot Skill Produces

The cash-flow-snapshot skill belongs to Anthropic's Small Business plugin, published in the anthropics/knowledge-work-plugins repository on GitHub. It gives Claude a workflow for forecasting a small business's cash over the next 30, 60 and 90 days. The forecast carries percentage-variance confidence bands and risk flags that identify specific problems by name. Results come in two parts: a concise summary in the chat and a downloadable XLSX workbook built with the xlsx skill.

Four kinds of request are meant to bring the skill into use. A user may ask "forecast my cash flow" or "will I make payroll," mention "runway," or say "cash crunch." The quick-start prompt is "Will I make payroll next month?"

The forecast covers three consecutive windows: 0–30 days, 31–60 days and 61–90 days. Expected inflows for a window are the accounts receivable (AR, money customers owe the business) due in it, adjusted for mean payment lag. Expected outflows are the accounts payable (AP, money owed to vendors) due in the window plus the fixed costs that fall in it. Net cash position is inflows minus outflows.

Two statistics about past payment behavior feed these figures, and the skill calculates both for every AR customer, or for every income source when the data comes from a CSV file. Mean payment lag is the average number of days between the invoice or transaction date and receipt of the money. Payment variance is the standard deviation of that lag across the last 6–12 payments. The mean adjusts when money is expected, and the variance sets how wide the confidence band is.

The plugin states that it does not provide financial, tax, legal or HR advice, and that its outputs should be reviewed by the owner and, where appropriate, a qualified professional before use.